**What each listed connector request contains**

For every connector that members of a Claude Enterprise organization have requested in claude.ai's directory, the Claude API reports several groups of fields. The connector itself is in `directory_connector`, with `id`, `name`, `description`, `url`, `directory_url` and `type`. The timestamps are `created_at`, `latest_requested_at` and `resolved_at`. The `resolved_by` object holds `user_id`, `name`, `email_address` and a `type` such as `user_actor`. The remaining fields are `status`, `blocked`, `connector_id` and `resolution_id`. Together they form an item of `type` `connector_request`, returned by List Connector Requests in the beta Connectors API.